**Q: I added web fetch to a Claude Messages API request and never got a call to answer. The reply already quoted the page. Did I miss a step?**

You missed nothing. Web fetch is a server tool, which means Anthropic's API does the retrieval while the request is in progress and inserts the fetched content into the conversation. Your application runs no code for it and returns no `tool_result`.

The timing changes in one case. If Claude calls web fetch and one of your client tools (tools your own application executes) in the same group of parallel tool calls, the response arrives with `stop_reason: "tool_use"` before the fetch has run. The API performs that fetch after you send back the `tool_result` blocks for the client tools.